**Training of large language models such as Claude**

Training is the process in which a large language model such as Anthropic's Claude is given a variety of content to learn from. That content is not limited to one format, and it includes material such as text, images and multimedia. The purpose of training on this range of material is for the model to learn the patterns and connections between words and content.